**Go SDK: how do I tell text from tool calls in `resp.Content`?**

Call `AsAny()` on each block. In the Anthropic Go SDK, the elements of a Claude Messages API response's `Content` are `ContentBlockUnion` values, a flattened struct, and `block.AsAny()` returns the actual variant. For a single kind of block, a type assertion is enough:

```go
for _, block := range resp.Content {
    if text, ok := block.AsAny().(anthropic.TextBlock); ok {
        fmt.Println(text.Text)
    }
}
```

A type switch also works, for example to pick out `anthropic.ToolUseBlock`, the variant that represents a tool call:

```go
switch variant := block.AsAny().(type) {
case anthropic.ToolUseBlock:
    fmt.Println(variant.JSON.Input.Raw())
}
```